Where should the cache breakpoint go when a Claude API request combines tool search with prompt caching? It goes on a non-deferred tool, using `cache_control`, since that property can't appear on a tool that is deferred. The tools that tool search discovers later are marked `defer_loading: true`, and this setting preserves the prompt cache: loading such a tool during the conversation leaves the existing cache entry valid.